"Public good" is the term that Agent Skill authors should apply to Claude's context window, the space holding everything Claude needs for a task. A Skill is one occupant among several: the system prompt, the conversation history, the metadata of other Skills and the actual request all sit there too. On-demand loading does not remove the concern. From the moment Claude loads a `SKILL.md` file, every token in it competes with that other material, which is the reason to keep the file concise.